Seven steps take Claude from a raw support issue to a finished escalation. Claude first understands the issue and gathers context, then assesses the business impact and decides which team should receive it. If the issue is a bug, reproduction steps are structured next. The escalation brief is then generated, and Claude ends by offering next steps. This workflow is defined in customer-escalation, a skill in Anthropic's customer-support plugin.